**Finding what influences sales beyond the CRM**

Did a product launch change sales momentum? What is influencing win rates? The evidence may sit outside the CRM, in market research stored in Google Drive or initiatives tracked in Asana. Claude can compare launch milestones with pipeline velocity, or read competitive intelligence while it examines win rates, once it can reach those tools. In Claude.ai, a user gives it that reach by adding the Google Drive or Asana connector to the existing CRM connection.